A clear, direct opening statement is the recommended way to begin a prompt to Claude. The statement uses an action verb, such as "Write," "Create," or "Generate," and it explicitly defines the task. Starting this way sets Claude up for success and gives much better results right from the start. Claude Academy's course on Claude with Google Cloud's Vertex AI presents this as the key takeaway of its lesson on being clear and direct.